Each time a new rule lands, a fintech's regulatory counsel finds himself explaining the company's products to Claude again and retyping the same instructions he gave last quarter.

Saving the working folder as a project removes that repetition. In Claude Cowork, the working folder is the folder on his machine that holds the regulation, product descriptions and current policies, selected through Add folder in the Claude desktop app. Once he saves it as a project, the product context, his instructions and memory stay attached. When the next regulation drops, they are already in place, and Claude continues to read from the folder and write the applicability brief and action table back to it.